**What Claude directory server metrics count**

Claude directory server metrics (beta) measure traffic that comes from Claude: claude.ai, Claude Desktop, Claude Code and other Claude surfaces. Two kinds of activity are not visible to Anthropic and so are not counted: connections people make to the server from other MCP clients, and local servers running on a user's own machine. As a result, the server's own logs can record activity that the developer portal does not show.